**Timeline of a first run of `/commercial-legal:cold-start-interview`**

The cold-start-interview skill belongs to the commercial-legal plugin (Commercial Counsel Plugin) in Anthropic's anthropics/claude-for-legal repository. It instructs Claude to work through these steps, ending in a practice profile that describes the team's contracts practice.

1. **State check.** Claude is told to read `~/.claude/plugins/config/claude-for-legal/commercial-legal/CLAUDE.md`. Markers such as `[PLACEHOLDER]` or `[Your Company Name]` mean a fresh interview goes ahead.
2. **Interview.** Claude follows the skill's interview script.
3. **Seed documents requested.** The request is for 5-10 recent signed agreements. More is better, and 20 gives a clearer pattern. An escalation matrix is also requested if the team has one. File paths, Google Drive links and record IDs from a contract lifecycle management (CLM) system are accepted.
4. **Seed documents read.** The instruction is to pull the team's actual playbook positions out of the agreements and note where stated positions differ from what was signed.
5. **Migration.** When a populated file with no `[PLACEHOLDER]` markers sits at `~/.claude/plugins/cache/claude-for-legal/commercial-legal/*/CLAUDE.md` but nothing is at the config path, Claude is to copy it over and show the user what was migrated.
6. **Profile written.** The file goes to the config path from step 1, with parent directories created as needed and the lawyer's own wording kept where possible. The plugin's other skills all read it before acting.
7. **Summary and next steps.** Claude is to report what it heard and ask "What did I get wrong?", then offer a test review ("Want to throw a contract at me?"). Only if a CLM is connected does it also offer to bulk-load the renewal register.